The Zoom plugin's Flutter setup guide, part of the Video SDK skill in Anthropic's knowledge-work-plugins repository, lists three core prerequisites for a Zoom Video SDK app built in Flutter. The first is a Flutter and Dart toolchain compatible with the wrapper version. The second is iOS/Android native setup aligned with what the package expects. The third is a backend service for generating Video SDK JWTs (JSON Web Tokens).